Avelumab, DBL2_02 and BMS-936559 were known PD-L1 binders that scored well in the Binder Gauntlet back-test on "all three", the mean ipSAE interface confidence of fast ESMFold2, full ESMFold2 and Protenix. Avelumab's variable region (Fv) reached 0.83 built heavy–linker–light and 0.82 built light–linker–heavy, the de novo binder DBL2_02 reached 0.81, and BMS-936559's Fv reached 0.64 and 0.68 in the same two orientations. Another de novo binder, DBL1_03, managed only 0.34.